How a CI job authenticates its federation changes on Claude Platform depends on the tool it runs. With an Anthropic SDK or the `ant` CLI, the client already configured for federation makes the calls. With curl, the job keeps the `org:admin` token it minted in `ANTHROPIC_AUTH_TOKEN`. Either way, the job then creates and manages issuers (OIDC provider registrations) and workspace-scoped rules via the Admin API, which completes the process of bootstrapping a workload to manage Workload Identity Federation. The `org:admin` rule that grants this access must itself be made in the Claude Console.